**`managed-mcp.json` and `managedMcpServers` in Claude Code**

`managed-mcp.json` and the `managedMcpServers` key are the two ways to supply managed MCP (Model Context Protocol) servers to Claude Code. The `managed-mcp.json` file is deployed alongside any delivery mechanism for managed settings, whether that is server-managed settings, MDM or OS-level policy, a `managed-settings.json` file, or the Windows `HKCU` registry. The `managedMcpServers` key provides the servers through a key instead.